**`WebVideoSDK`**

`WebVideoSDK` is the global that the Zoom Video SDK for Web exports when it is loaded from the CDN without a bundler. The CDN build does not export `ZoomVideo`, the name used when importing the NPM package. The Zoom plugin for Claude notes that the global's `.default` property must be used, and its example assigns that property to a `ZoomVideo` constant before creating a client:

```javascript
const ZoomVideo = WebVideoSDK.default;
const client = ZoomVideo.createClient();
```